**Can I rewrite only the read-only side of a Claude Tag Bundle and leave Claude's write access alone?**

Yes. In the Anthropic Python SDK, `update` takes the Bundle ID plus `repositories` (the write access list) and `read_only_repositories`. A list that you don't send is kept as it is:

```python
client = anthropic.Anthropic()

result = client.beta.organization.claude_tag.bundles.repositories.update(
    "capp_011CZkZjLP1cWxj5EtMmdgbq",
    read_only_repositories=["acme/docs", "acme/web"],
)
```

This request leaves the write access list untouched. The list that you do send is a full replacement, though: afterward the read-only list holds exactly `acme/docs` and `acme/web`, and any entry that was there before but isn't in the request is removed. The method is part of the Claude Tag API, which is in beta and limited to Claude Enterprise organizations.